`packages` preinstalls dependencies in a Claude Managed Agents (beta) cloud sandbox, with one list per package manager. The Python SDK example below requests three `pip` packages and one `npm` package. Note the networking line: when an environment pairs `packages` with `limited` networking, `allow_package_managers` must be `true`, or the API answers the request with a 400 error.

```python
environment = client.beta.environments.create(
    name="data-analysis",
    config={
        "type": "cloud",
        "packages": {
            "pip": ["pandas", "numpy", "scikit-learn"],
            "npm": ["express"],
        },
        "networking": {"type": "limited", "allow_package_managers": True},
    },
)
```